**409 on workspace creation with a CMEK key attached, Claude API. Conflict with what?**

Look at `error.details.error_code` in the response body. If it reads `external_key_changed`, the conflict is with a change to the key: the external key changed while your request was validating it. The external key is the customer-managed encryption key (CMEK) configuration that you named in `external_key_id` when calling Create Workspace (`POST /v1/organizations/workspaces`). The fix is to send the request again.

Of the endpoint's own error codes, `external_key_changed` is the only one with HTTP status 409. A similar retryable code, `external_key_validation_timed_out`, uses status 400 and asks you to wait a moment before resending.